**One click and one consent screen to register an issuer**

A single **Connect** click and one approval are all a customer's administrator needs to register a trusted issuer from inside Claude's auto-connect setup. After approval, the issuer URL travels from Claude to the connector's server, and a tenant ID comes back when the product has one. It makes no difference whether Claude or the customer's identity provider issues the identity assertions. Building this is recommended though not required, and it comes after the authorization server requirements are met. Enterprise Managed Auth (Claude Team and Enterprise plans) calls it express admin setup.